**`cowork_vm_node.log`: the sandboxed shell's proxy**

`cowork_vm_node.log`, in the logs directory of Claude Desktop on 3P (third-party inference), records the proxy state of the sandboxed shell, the isolated environment where a task's commands such as `curl`, `pip`, and `npm` execute.

* `[VM:start] guest egress pinned to fixed proxy at …` (or `PAC script at …`): a proxy key was pinned when the sandbox started.
* `[VM:start] PAC fetch from … failed (…); guest connects directly`: the sandbox's copy of the PAC (proxy auto-configuration) script was not downloaded, so the sandbox connects directly.